# Troubleshooting: tokens issued when they should be refused (Enterprise Managed Auth)

These entries apply to an authorization server behind a Claude connector that supports Enterprise Managed Auth (auto-connect) on Team and Enterprise plans. The first three concern express admin setup, in which Claude asks for a setup scope so that it can register a trusted issuer for a customer's workspace:

```http
GET /authorize?response_type=code
  &client_id=your-registered-client-id
  &redirect_uri=https://claude.ai/api/mcp/auth_callback
  &scope=ema_issuer:manage
  &resource=https://mcp.example.com
  &state=opaque-value
  &code_challenge=pkce-challenge&code_challenge_method=S256
```

**Symptom: a regular member approved `ema_issuer:manage`.**
Only a workspace administrator may approve this scope. Refuse it for anyone else.

**Symptom: the scope went to a different client, or to a redirect URI that matched only in part.**
Both requests must fail. The scope is refused for another client, and the redirect URI has to match in full.

**Symptom: an everyday sign-in can reach issuer setup.**
Close two gaps. An ordinary sign-in that asks for `ema_issuer:manage` must not receive it. The setup endpoint, which your token response names in `ema_setup_endpoint`, must also reject the token from such a sign-in.

**Symptom: an identity assertion produced a token although one `resource` value named someone else's server.**
This one occurs in the assertion exchange, where Claude sends a signed JWT to your token endpoint. Check the `resource` claim and the `resource` parameter independently. If either is not one of your servers, refuse the request, even when the other is correct.

Each of these refusals is a case to check before launch, and every such case must pass before you declare support on your listing.